**`Bad packet length` after setting up a container connection**

Oskar long ago configured `ssh build.example.com` to drop him straight into his container. To use Claude Desktop SSH sessions in that container, he added a new `~/.ssh/config` entry:

```text
Host devbox-container
  User dev
  ProxyCommand ssh build.example.com docker exec -i devbox /usr/sbin/sshd -i
```

Testing it with `ssh devbox-container` gives `Bad packet length`.

The cause is his older entry. The `ProxyCommand` runs `ssh` to `build.example.com`, and the entry for that machine must not set `RemoteCommand` or `RequestTTY`. If either one remains, `ssh` reports `Bad packet length` or `Cannot execute command-line and remote command.`

Oskar should take both settings out of the `build.example.com` entry. This changes his old shortcut: `ssh build.example.com` now opens a shell on that machine, not in the container. He reruns `ssh devbox-container` until it opens a container shell without a prompt, then enters that name in Desktop's **SSH host** field.